Kwame keeps a shared folder of team customizations, with skills, custom commands and agent definitions under its `.claude` directory. He points a Claude Code bare-mode run at it with `--add-dir` and finds that his custom commands and agents are missing.

Bare mode, enabled with `--bare`, skips auto-discovery to start faster, and a directory named with `--add-dir` is a special case. Claude Code loads skills from that directory's `.claude/skills/` folder, but it still skips the `.claude/commands/` and `.claude/agents/` folders.

There is a further limit since v2.1.286: bare mode sends no system reminders, so Claude doesn't receive the list of available skills, including those from an `--add-dir` folder. For the agents, Kwame passes them explicitly with `--agents <file-or-json>`, the flag that loads custom agents in bare mode.